**Q: Diode Computers' Zener is built on Starlark, correct? And where does pcb fit?**

Correct. Zener is a domain-specific language built on top of Starlark, and its purpose is to describe printed circuit board (PCB) schematics. Diode Computers develops and maintains it. The company also develops and maintains pcb, a separate piece of its tooling that uses the Zener language to provide automations on top of KiCad. So Zener is the language in which a schematic is described, while pcb supplies the automations. Anthropic described both in its December 12, 2025 article about working with Diode on circuit board reference designs.